An entry in `upstream.allowed_ips` lets the proxy of an MCP tunnel (Claude Platform, research preview) dial an upstream MCP server whose address lies outside the RFC1918 private ranges. Add one only when the address is legitimate, and choose the narrowest CIDR block that covers it. The list replaces the RFC1918 default, so keep any private ranges that your other servers need. Stay away from `0.0.0.0/0` except in local testing, since that value switches off the proxy's SSRF (server-side request forgery) protection completely.